`prioritizing-automation-candidates`, included in the Quality Supervisor plugin on the Claude marketplace, ranks a Qase project's manual test cases. The ranking criterion is how much manual QA time would be saved by automating each case. For every case it also recommends the layer at which to automate, choosing among e2e (end-to-end), API and unit.